Windsor.ai for Paid Media, a plugin in the Claude marketplace, supports several changes in LinkedIn Ads. It can pause or enable campaigns and ads, and it can set budgets, schedules and targeting. It also creates ads from existing posts. According to the listing, Claude asks the user to confirm each change, and new ads start paused or as drafts.